**Q: The comments in my Claude Docs draft are distracting. Is there a key to hide them, and does it work while I'm typing?**

Option+Shift+C on a Mac, or Alt+Shift+C on Windows, hides comments, and the same combination shows them again. It comes with a focus condition: focus needs to be on one of the doc's own controls. If you're in the middle of typing, press Escape first to leave the text, which is one way to meet that condition, and then press Option+Shift+C (Alt+Shift+C). Follow the same steps when you want the comments visible again.